**First step for bringing Claude into a team channel**

A team that wants Claude working in one of its channels, for instance to write up decisions and action items from posted call transcripts, begins with something small. Someone adds @Claude to the channel, then looks at what Claude is able to read in it. That is the starting point for using Claude Tag.